Spoken conversations reflect what is happening inside an organization more currently than any written documentation does, according to Ali Haghani. That belief drives a long-term plan, described in an Anthropic case study, to move beyond notes for single meetings toward organizational intelligence and to become the place organizations treat as their default source of truth. Haghani is a co-founder of the company pursuing this plan, the Claude-powered meeting platform Circleback.